**Getting and updating the Zoom Room account profile**

Retrieving the Zoom Room account profile corresponds to the granular OAuth scope `zoom_rooms:read:account_profile`, and modifying it corresponds to `zoom_rooms:update:account_profile`. Either string is completed with `:admin` or `:master`, and both endings are listed for both operations.

```text
Get Zoom Room account profile     zoom_rooms:read:account_profile:admin
Update Zoom Room account profile  zoom_rooms:update:account_profile:master
```

The two endpoints sit in the Zoom Rooms Account table of `granular-scopes.md`, the OAuth reference file that the Zoom plugin carries in Anthropic's knowledge-work-plugins GitHub repository.